**Telemetry variables pushed through `/managed/settings`**

`/managed/settings` is the path through which the Claude apps gateway turns on telemetry for connected clients. The Claude Code CLI has telemetry off by default. Once `gateway.yaml` sets both `telemetry.forward_to` and `listen.public_url`, the gateway pushes six environment variables:

- `CLAUDE_CODE_ENABLE_TELEMETRY=1`
- `OTEL_METRICS_EXPORTER`
- `OTEL_LOGS_EXPORTER`
- `OTEL_TRACES_EXPORTER`
- `OTEL_EXPORTER_OTLP_ENDPOINT=<public_url>`
- `OTEL_EXPORTER_OTLP_PROTOCOL=http/protobuf`

A seventh, `OTEL_RESOURCE_ATTRIBUTES`, is pushed as well when you add your own labels with `telemetry.resource_attributes`.